Skills and plugins each get their own lesson in the Claude Academy course "Introduction to Claude Cowork". Skills are presented as a way to teach Claude Cowork your way of working, in the lesson "Skills: Teach Claude Cowork your way". Plugins are presented as a way to encode a team's expertise, in the lesson "Plugins: Encode your team's expertise". Both lessons appear in the "Make Claude Cowork yours" part, with skills coming first.